`updateChart(chart, newLabels, newData)` is the function that the build-dashboard skill, in the data plugin of Anthropic's anthropics/knowledge-work-plugins repository, uses to refresh an existing Chart.js chart after a filter changes. It first assigns the new labels, then checks the shape of `newData`. An array whose first element is itself an array is handled as multiple datasets, each written to the dataset at the same index. Any other `newData` goes into the first dataset.

```javascript
function updateChart(chart, newLabels, newData) {
    chart.data.labels = newLabels;

    if (Array.isArray(newData[0])) {
        // Multiple datasets
        newData.forEach((data, i) => {
            chart.data.datasets[i].data = data;
        });
    } else {
        chart.data.datasets[0].data = newData;
    }

    chart.update('none'); // 'none' disables animation for instant update
}
```